**Conventional road appraisal compared with TARA**

A Code with Claude session description sets two ways of appraising a road side by side: the conventional process, and TARA, an AI tool that a Kampala transport engineer made using Claude Code. The figures below are the ones that description gives.

| | Conventional road appraisal | TARA |
|---|---|---|
| Time | Weeks | 5 minutes |
| Cost | Tens of thousands of dollars | $6 |

On time, the comparison is between work measured in weeks and work measured in minutes. On cost, it is between a bill in the tens of thousands of dollars and a charge of $6. For those 5 minutes and that $6, the description says, TARA goes from dashcam footage to a complete economic appraisal.

A second time figure is attached to TARA, and it measures something different. The 5 minutes are how long the tool takes to produce an appraisal, while 6 days is how long the tool took to build. Its creator did that work solo, for a hackathon that drew roughly 500 submissions, and the Keep Thinking Prize went to TARA.

TARA was the subject of a session at Code with Claude. The session's page address gives its title as "How I used Claude Code to build an AI road appraisal tool."